**Swapped models, now session creation fails**

*Same create-session request as yesterday, different model. 400, code `async_tools_unsupported`, message says "does not support async tools". Bug?*

It isn't a bug. In Claude Managed Agents (beta), that message means that one of the session's models lacks support for async tools, and the message names which one. Read the model name there first, since it may belong to a predefined agent that your agent lists rather than to the model you swapped in.

There are two ways out. If you need async tools, pick a model that supports them. If you don't, drop the `async_tools` field from the request (`asyncTools` in Java and PHP, `AsyncTools` in C# and Go) and create the session without them.